Before handing a loaner laptop back, a contract web developer wants the Claude desktop app gone from its Ubuntu system, along with whatever package source came with it.

Removing Claude Desktop on Linux (beta) takes one command:

```bash
sudo apt remove claude-desktop
```

This also clears out the apt repository entry and the signing key that the package itself registered. What it covers depends on how he installed, though. He had followed the step that adds Anthropic's apt repository by hand, and an entry he added himself has to be deleted separately:

```bash
sudo rm /etc/apt/sources.list.d/claude-desktop.list
```

The second command is for people who added the repository entry themselves. If the package registered the entry, the first command removes it.